Most messages to a chess coaching bot are small talk, but some ask for deep analysis of a position. Its author wants Claude Sonnet 5.5 to work harder only on those turns. The first attempt, raising the level partway through a conversation, came back as a 400 error.

The cause is the bot's thinking setting, `thinking: {"type": "between_tools"}`, which runs Claude Sonnet 5.5 without up-front thinking. Under that setting, effort (the control for how much the model thinks) can't change mid-conversation. A per-message `output_config.effort` that differs from the level already in effect returns a 400 error.

There are two ways forward. The author can keep `between_tools` and hold one effort level for the whole conversation. To vary effort for each turn, the author has to use adaptive thinking instead, which per-message effort changes require. Per-message effort is in beta.